**401, 402 and 403 on the Claude API**

Three neighboring statuses cover identity, billing and access:

| Status | Type | Meaning |
| --- | --- | --- |
| 401 | `authentication_error` | Credential problem, such as a malformed, revoked or expired API key |
| 402 | `billing_error` | Billing or payment information problem |
| 403 | `permission_error` | The API key may not use the specified resource |

Payment details, organization access and workspace settings are checked in the Claude Console (https://platform.claude.com). On Claude Platform on AWS, payment details are in AWS Marketplace.